**ID lookups and kept lists for risky tool values**

An ID lookup or a kept list lets a risky Claude API tool get its sensitive values from the application's own records. With a lookup, the tool takes only an ID, and the code behind it finds the payee, address, or URL. With a list, the code checks the value in Claude's call against entries that the application maintains. In both designs, such a value is never used straight from Claude's call.